After a reorganization, a team lead faces a pile of tickets to reassign, one filed under the wrong project and another worth duplicating. The issue management requirements in the Canopy build plan address each case. The plan, `prompts/canopy/BUILD_PLAN.md` in Anthropic's archived repository anthropics/riv2025-long-horizon-coding-agent-demo, specifies a JIRA-like app.

For the pile, bulk operations on multi-selected issues can change assignee, change priority, add or remove labels, move to a sprint, or delete. Moving the misfiled issue to another project updates its key prefix. Cloning duplicates an issue with a new key. The plan also covers creating and editing issues, deleting with confirmation and an option to archive instead, parent-child linking (epic-story and story-subtask), watching an issue to track changes, and sharing one by copying its link to the clipboard.